A vineyard-management startup exposes its harvest records through a tool server on the web. A new developer wants the company's agent to reach it, and her draft puts an access token right beside the server address.

Claude Managed Agents keeps those two things apart. The tool server is an MCP server, and the agent declares it in the `mcp_servers` array of the beta TypeScript call `client.beta.agents.create`, using a type, a name and a URL:

```typescript
const agent = await client.beta.agents.create({
  name: "MCP Agent",
  model: "claude-opus-5-6",
  mcp_servers: [
    { type: "url", name: "my-tools", url: "https://my-mcp-server.example.com/sse" },
  ],
  tools: [{ type: "mcp_toolset", mcp_server_name: "my-tools" }],
});
```

No authentication goes in this declaration, so her token comes out. MCP credentials belong in a vault, a store of credentials that a session attaches through `vault_ids`. The `mcp_toolset` entry is what gives the agent the server's tools.